Claude's embedded text watermark, the invisible mark that supported Claude models weave into generated text, needs enough text to be detected reliably. A very short passage leaves too little material for a dependable signal, so it may not carry a detectable watermark even though Claude wrote it. For brief passages, a result of "no mark found" therefore cannot rule out that the words were AI-generated.